**One laptop's `remote-server.log` never mentions `claude-desktop-ssh/settings.json`. I assumed updating Claude Desktop on it would be enough to apply our host's time limit. Isn't it?**

Not immediately. A log with no line about that file means the device's remote server on the SSH host comes from a Claude Desktop version earlier than 6.6395.0. Such a server ignores `/etc/claude-desktop-ssh/settings.json`, the file that sets the unattended time limit on a Linux host.

Updating the device is required, but it doesn't stop the old server. That server keeps running until Claude Desktop replaces it at a later connection, or until you end it yourself. Afterward, connect from the updated app, wait a minute, and check the log for a line such as `sets an unattended limit of 60 minutes`.